**First Managed Agents script ran with no beta setup. Did I skip something?**

*A coworker told me Claude Managed Agents is beta and requires a special header. My script creates a session through the Anthropic SDK and I never set one. Why did it work?*

Your coworker is right: Managed Agents is in beta, and its API requests need a beta header. You didn't see it because the Anthropic SDK attaches the required header itself on the Managed Agents namespaces (such as `client.beta.sessions`) and on the memory store namespace (`client.beta.memory_stores`).

One call is left to you. Listing the files of a single session, which means calling `files.list` with a `scope_id` filter, requires `managed-agents-2026-04-01`, and `client.beta.files` doesn't add it. Pass that value by hand on that call.